"What are you still wondering about?" is the closing reflection prompt for students in every tier of a differentiated science lesson. It matches across the groups because it is drawn from `shared`, as are the vocabulary, the Claim / Evidence / Reasoning (CER) sentence supports and the anchor task headed "If you finish early". Teacher material such as notes, look-fors and rationale stays off the student pages entirely. These rules from Anthropic's `k12-lesson-differentiation` skill apply to the documents `worksheet_group_a`, `worksheet_group_b` and `worksheet_group_c`.